**Q: I'm designing a client-side throttle for the Claude API. Counting calls per minute should be enough to avoid 429s, right?**

No, a call counter covers only one of three per-minute limits. The Claude API limits requests per minute (RPM), input tokens per minute (ITPM) and output tokens per minute (OTPM), and going over any of them returns a 429 `rate_limit_error`.

A handful of calls can exceed ITPM if each carries a very large prompt, or OTPM if each produces a lot of text, while your RPM counter still looks healthy. Have the throttle account for tokens going in and tokens coming out as well as calls. The response headers matching `anthropic-ratelimit-*-limit` show your limits, and those matching `anthropic-ratelimit-*-remaining` show the quota that is left.